A community theater's volunteer runs everything on one machine with Docker Compose, including the MCP tunnel that lets Claude Enterprise reach the costume inventory. Setup fails, and the log refers to `tunnel.id`. Searching the deployment directory for that string is the wrong approach, because the setup log uses the Helm chart's names even on Docker Compose.

The names translate like this:

| Name in the log | Location on Docker Compose |
| --- | --- |
| `tunnel.id` | `TUNNEL_ID` in `.env` |
| `tunnel.domain` | `TUNNEL_DOMAIN` in `.env` |
| A key of the `mcp-tunnel` Secret | A file in `data/` |

So the volunteer opens `.env` and looks at `TUNNEL_ID`. After the cause is corrected, setup gets run again from the install's deployment directory, unless the fix for that error gives another step.